Mei is building an internal admin panel and wants to edit how a bot account belongs to one team area. She finds no way to change the entry on the object she has been using, so her panel removes the bot and adds it back each time.

The Anthropic Python SDK exposes service-account workspace membership from two sides, and Mei is on the smaller one. `client.organization.service_accounts.workspaces` starts from the service account and offers `list`, `add` and `remove`. `client.organization.workspaces.service_accounts` starts from the workspace and offers `retrieve`, `update`, `list`, `add` and `remove`. Both use the `ServiceAccountWorkspaceMember` type, but only the workspace side has `retrieve` and `update`. Switching sides replaces her remove-and-add workaround with a single call, in which `workspace_id` is passed by name.

```python
# client is the SDK client; params holds the request's parameters
entry = client.organization.workspaces.service_accounts.update(
    service_account_id, workspace_id=workspace_id, **params
)
```